Before wiring a hosted agent into his web app, frontend developer Kwame wants to send it one question by hand and see what comes back.

On the Modal tier of the Claude Cookbook recipe "Hosting your agent", deploying the Python Claude Agent SDK agent prints the sandbox ID, URL and token:

```bash
python hosting/modal/modal_app.py
```

With the printed values saved as `MODAL_URL` and `MODAL_TOKEN`, he posts a prompt to a session called `demo-1`:

```bash
curl -N -s -X POST "$MODAL_URL/sessions/demo-1/messages" \
  -H "Authorization: Bearer $MODAL_TOKEN" \
  -H 'Content-Type: application/json' \
  -d '{"prompt":"Give me a one-sentence summary of the Claude Agent SDK."}'
```

The reply streams as `event: message` events whose data are SDK messages, such as the init message, tool calls, the answer and the result, and it ends with `event: done`. The URL is public and only the token gates it, so Kwame doesn't share both.